**Aren't strict tool use and structured outputs two names for one feature? Both sound like "make the JSON valid".**

They are separate Claude API features, and they constrain different things. Strict tool use, turned on with `strict: true` on a tool definition, makes the inputs of a tool call match that tool's schema. Structured outputs shape Claude's response itself into a fixed JSON form.

Say you define `create_invoice` and need its arguments to fit the `input_schema`: that calls for strict tool use. If instead you need the reply as a JSON object with set fields, structured outputs are the fit.

Both serve as alternatives to forced tool use on models that reject it with a 400 error, such as Claude Fable 5.2 and Claude Opus 5.5. With either alternative, `tool_choice` stays at `auto`.